A team lead has added an AI assistant to a Slack channel where five people work, and she wants to know whose logins it uses when it opens a pull request or queries the warehouse. In Claude Tag, it uses none of theirs. Anthropic calls the arrangement agent identity and describes it as the foundation of Claude Tag's access model.

Under agent identity, Claude holds its own accounts, set up by an admin and tied to the workspace. It posts in Slack as the Claude app, opens pull requests as the Claude GitHub App, and queries the warehouse under a service account that an admin provisions. Admins define a baseline identity at the workspace level, every channel inherits it by default, and they can override it per channel. Anthropic's reasoning is that when several people steer one agent, no single person's permissions are always the right choice.